**Q: Risk detection paused an agent in our self-hosted Claude Managed Agents deployment. That pause is a safety measure, so surely it survives a database restore?**

A: Not if the pause came after the backup. Restoring a database backup lifts later agent pauses, and pauses from risk detection are included.

To preserve them, follow the "Keep a pause through a database restore" procedure, which sends you back to the regular restore steps at the right point. Skip it only if you're sure of two things: no agent was paused since the backup, and no sandbox was force-stopped since the backup. If you can't confirm both, use the procedure.